# Questions to settle before connecting Claude to a provider's browser

A hosted browser is one that a service provider runs for you. When you pair it with the browser toolset (beta, Claude Python and TypeScript SDKs), responsibility is divided, and these questions show where.

**What can the browser's network reach?** Ask the provider, which controls both egress and host isolation. Egress rules on your own infrastructure don't cover the hosted browser. Among checks on its requests, only your driver's request hook remains yours.

**Which of my checks still work?** The URL policy, request interception, and the `confirm` callable that approves calls all execute in your process, as they do for any remote browser, including one in another container or at a DevTools URL.

**Does the task need uploads?** Enable `file_upload` only if the driver brings a `BetaFilePolicy` of its own that validates upload paths on the browser's side. That policy vets the paths and document IDs of each upload and controls whether a download's path is shown to Claude.

**Does it need downloads?** Configure the browser to refuse them, except where its host has the confined download setup.

**Where might secrets be printed?** A session's connection URL may embed a key. Neither that URL nor the provider's API key belongs in logs, tool results, or error text.

**Are sessions recorded?** A recording duplicates everything Claude saw and typed, and the provider's retention terms decide what happens to it.

**Is hosted output safer to trust?** No. Whatever a page returns is untrusted: its text, screenshots, console and network entries, tab titles, and download names.